**The Claude's memory page**

**Claude's memory** is the page where users of Claude Desktop on third-party (3P) read, edit, and delete the notes Claude has saved. It opens from **Settings > Your Claude** with the **Open** button beside it, where sessions run on the device and the configuration turns on the Claude tab. Each note appears with a summary and the time it was last updated, and a project's notes are listed under that project's name. Versions before Claude Desktop 20.3155.0 also require a device that can run Claude's virtual machine.